**The same request arrives twice from Claude**

Imagine a tool that places an order in the background. Its output has been delivered, yet Claude asks for the tool again without using that output. This is rare with async tools on the Claude API, but a second order would spend money. The handler can reply with the existing job if it is still running, or with the saved result if it has finished, and launch nothing new. That design is what making a repeat call safe means, and it applies wherever a rerun costs money or changes something.